"Current date", "guest name" and "mode: checkout" are templated into the first lines of a hotel concierge bot's instructions on Claude Opus 4.8, and cached conversation turns keep being reprocessed.

Claude API prompt caching matches the prompt from the front, so changing values in `system` invalidate everything downstream. The system prompt should stay frozen, with dynamic context sent later in `messages`, where a message at turn 5 invalidates nothing before turn 5.

Claude Opus 4.8 supports mid-conversation system messages with no beta header, subject to platform availability:

```json
"system": [{"type": "text", "text": "<stable core>", "cache_control": {"type": "ephemeral"}}],
"messages": [
  ...history,
  {"role": "user", "content": "Can I leave my bags?"},
  {"role": "system", "content": "Mode: checkout."}
]
```

This message cannot be `messages[0]`. Where `role: "system"` messages aren't supported, the context goes in a user message as text.